A dashboard that tracks agent sessions can stay current without polling or holding an SSE stream, by letting Claude Managed Agents send it webhooks. Each payload is thin, so the backend first learns what happened by reading `data.type`. Next it loads current state, using the ID named after the resource: `data.session_id` when the resource is a session, and not the deprecated `data.id`. Last, it answers with a status anywhere in the 2xx range, which acknowledges the delivery. These three actions make up the webhook handler. The lookup in the Anthropic Python SDK, given a verified `event` and a hypothetical `update_dashboard` function:

```python
if event.data.type == "session.status_terminated":
    session = client.beta.sessions.retrieve(event.data.session_id)
    update_dashboard(session)
```